**I've already concatenated all the Managed Agents preview deltas. Why not save that string as the message and skip the final event?**

Because the preview is only a scratch buffer. In Claude Managed Agents (beta), you collect live-preview text under the key `(event_id, index)` for display while the model generates. When the buffered `agent.message` arrives, discard what you accumulated and render that message's content, which is the authoritative record.

The two can differ: under load the server may shed deltas, leaving you with just a prefix of the text, while the buffered message still arrives complete. The dependency runs one way only. A client that ignores previews altogether still receives a complete, correct stream.